Session transcripts in Claude Managed Agents (beta) persist until you delete them. The reason is that sessions are stateful resources. A session whose agent uses dynamic workflows, writing programs that run many agents and starting runs of them, is treated the same way. This persistence is part of the product's zero data retention (ZDR) status, which is "Not eligible" except for self-hosted Managed Agents under Legacy ZDR.